Every Claude.ai user had access to JavaScript execution in Claude.ai from October 24, 2024, the day Anthropic announced it. The access came with a status attached: the capability was in feature preview, which users switched on for themselves. The feature offered to all Claude.ai users on those terms was the analysis tool, which let Claude write code and run it for data analysis.